**I need to give Claude one more repo in Slack today. Should I write a script against the Claude Tag API, or is that overkill?**

For a single change, skip the script and edit the Claude Tag Bundle in claude.ai. The Bundle is what you attach in Slack to give Claude access to GitHub repositories.

The Bundle repositories API (part of the Claude Tag API, in beta and limited to Claude Enterprise organizations) suits these situations:

* You want the list of repositories that Claude can use from Slack kept under version control.
* A pipeline should grant a team's repositories or take them away.
* Claude should be able to read a repository without writing to it.

If additions like today's become routine as teams come and go, the pipeline case applies and the script is worth writing.